**Only one situation ends in a renewal after a restore**

Consider an added Docker Compose host of a Claude Enterprise MCP tunnel that uses your own server certificate and has just had `data/` restored from backup. Two cases describe it, and the earlier one applies: copy in your current certificate. An added host without your own server certificate takes a copy from the first host. Renewal is reserved for the first host when the certificate is not your own. There, in the deployment directory, run `renew-cert`:

```bash
docker compose run --rm -T setup renew-cert --output=dir:/data --renew-before=720h
```